**One set of hooks for the CLI and the SDK**

A team that works in the Claude Code CLI and also runs agents built on the Claude Agent SDK may want the same hooks active in both places. The way to share them is to define them in `settings.json`, which makes them filesystem hooks, as opposed to programmatic hooks passed as callbacks to `query()`. An SDK agent picks them up only if its setting sources cover that file. In Python, the project's `.claude/settings.json` is loaded like this:

```python
options = ClaudeAgentOptions(setting_sources=["project"])
```